Suppose you ask Claude for a piece of content that runs past about 15 lines and makes sense to a reader who never saw your conversation. If it is also the sort of thing you will probably revise, reuse elsewhere, or look at again later, Claude delivers it as an artifact, an editable and shareable item that opens next to the chat. The 15-line figure is typical for content substantial enough to qualify, and it sits alongside the other conditions of being self-contained and reusable.